Trimming web results before they land in Claude's context window lowers token cost and improves performance. Since February 17, 2026, the web search and web fetch tools on the Claude API have done this through dynamic filtering, which relies on code execution to filter the results. Anthropic also stopped charging that day for code execution used alongside web search or web fetch. Running code execution standalone, apart from those two tools, is still priced separately.